**Q: After we archive a compromised MCP tunnel, will our existing connectors pick up again once the replacement is running?**

**A:** They won't. Archiving a Claude Enterprise MCP tunnel is permanent, and afterward you add the connectors again with new URLs. An Owner archives from [**Organization settings > Tunnels**](https://claude.ai/admin-settings/tunnels) by opening the tunnel's three-dot menu and selecting **Archive**, then tells the engineer who runs the stack. That action closes the tunnel's connections. It does not revoke the tunnel's tokens, so the Owner revokes the setup tokens and connect tokens as a separate step, except for a tunnel whose banner said "This is a beta tunnel."